After a routine reboot, a developer prototyping a recipe-planning assistant finds that every agent he defined and every conversation from yesterday has vanished. He has been working around it with a script that recreates the agents each morning.

The cause is the default storage in self-hosted Claude Managed Agents, in which you run the server, its database, and the sandboxes. By default no database is set up. In that state the server holds data such as agents, sessions, and session history in memory, and a restart erases it.

The fix is to set up a database for the server. With one in place, the server stores agents, sessions, and session history there, and sessions and their history remain until he deletes them. He can then retire the morning script.